**Q: Our security tool pulls Claude for Government audit events continuously. What's the right order for swapping its admin API key without a gap?**

Bring the new key into service before you retire the old one:

1. Create a new admin API key with the same choices under **This key can read** as the old key.
2. Switch the tool to the new key.
3. Confirm that data still arrives.
4. Revoke the old key.

Matching the choices matters, because a key that reads only one of the Compliance API and the Analytics API gets a 403 error from the other. Leave revocation for last: it takes effect immediately and can't be undone, so revoking first would interrupt the tool.